`ant beta:worker poll`, started as a single process that executes the tools of every session, is the local-experiment pattern for your own workers on a self-hosted Claude Managed Agents server. That process holds the environment key and doesn't clone repositories, so use it for nothing else. The second pattern covers all other uses: start a separate container for each session and run `ant beta:worker run` in it. Build that container's image to the custom sandbox image requirements (packages, shell settings, and two release archive scripts), and keep `ANTHROPIC_ENVIRONMENT_KEY` out of it.